**I assumed the monday.com AI Connector was read-only, basically a way for an assistant to look things up on my boards. Is that right?**

No, it writes as well as reads. According to monday.com's listing in the Claude marketplace, the monday.com AI Connector brings the platform's core capabilities directly to agents and AI assistants. Searching boards is one of those capabilities, but the others change data: creating and updating items and columns, assigning owners, setting timelines and posting updates. The listing says these capabilities enable a wide range of work management and CRM (customer relationship management) use cases across teams and departments.